**Which tools does the Plotly Cloud plugin give Claude?**

Nine. Plotly Cloud, the Claude marketplace plugin for building Plotly Dash apps and deploying them to Plotly Cloud, lists these tools:

- `authenticate`
- `create_app`
- `delete_app`
- `get_app_logs`
- `get_app_status`
- `get_app_thumbnail`
- `list_apps`
- `publish_app`
- `stop_app`

Every tool except `authenticate` has "app" or "apps" in its name. Three begin with `get_app_` and cover logs, status and thumbnail. Stopping and deleting are separate tools, `stop_app` and `delete_app`, as are `create_app` and `publish_app`. The plugin's listing describes its overall purpose as letting Claude create, deploy, and manage interactive Dash data apps without the user leaving the chat.